Test cases, a grader and a harness are the three pieces that `/claude-api build-eval` asks about before building an eval for a Claude application. Test cases may be as informal as a spreadsheet. A grader is a scoring function for outputs, and a harness is a script that runs the app over inputs. Whatever exists gets used, and only the missing parts are built. The workflow states which pieces are being reused and which are being added before anything is written.